Enabling 30-day retention on a workspace is not the only response to the Claude API's data retention error. Switching models is one route, and Claude Opus 5.5 is an example of a model that doesn't require retention. If the model wanted is Claude Opus 5.6, the organization can find out whether eligibility under Legacy ZDR, the legacy zero data retention arrangement, is open to it. Qualifying organizations can also preserve zero data retention through Enterprise Frontier Safeguards.